**For browser state, is reporting just the focused tab enough? Custom Claude driver, Python SDK.**

List every open tab and flag the focused one. In the SDK browser toolset (beta in Python and TypeScript), a driver's state report has two parts. The `tabs` part holds one entry per open tab with `tab_id`, `title`, `url` and a boolean `active`, which is true when the tab's id equals the backend's active tab. The `state_changes` part carries what changed since the last report. Python wraps the report in `BetaBrowserState`, with `BetaBrowserStateTabEntryParam` entries:

```python
def _browser_state(self, context: BetaToolsetCallContext) -> BetaBrowserState:
    return BetaBrowserState(
        tabs=[
            BetaBrowserStateTabEntryParam(
                tab_id=tab.id,
                title=tab.title,
                url=tab.url,
                active=tab.id == self.backend.active,
            )
            for tab in self.backend.tabs()
        ],
        state_changes=self.backend.drain_changes(),
    )
```

`self.backend` is your own wrapper around an automation library such as Playwright, so `tabs()` and `drain_changes()` are methods you write.